For zero data retention (ZDR), fast mode on Claude Platform is listed as eligible, with restrictions applying to Covered Models. Fast mode, the premium option for higher output tokens per second, uses the same Messages API endpoint as standard requests and differs only in running faster inference. ZDR consequently applies whichever speed setting a request uses.